**My handler for `wait` throws if the job table is empty, since Claude would only wait after starting something. Safe assumption?**

It isn't. Once the wait tool (`wait_20261101`) is in `tools` on a Claude API request to a model that supports async tools, Claude can call `wait` in any response, even with no async call running. Your application still has to answer. In that case don't delay: reply with an ordinary `tool_result`, for which Anthropic recommends the content `No call is running.`

Forced tool use is another route to the same situation. The wait tool is counted among the request's tools, so wherever forced tool use is allowed, a `tool_choice` of `any` can land on it and a `tool_choice` of `tool` can name it.